A developer at a museum is launching an audio-guide chatbot on the Claude API and has just configured trace export. Nothing appears in the dashboard yet, and she can't tell whether Anthropic has sent anything or whether her endpoint refused it.

The OpenTelemetry settings page in the Claude Console answers this. Its **Delivery** column gives one of four states for each destination, the endpoint that receives spans:

* **No data:** the API has not attempted a delivery so far.
* **Healthy:** the most recent delivery went through.
* **Failing:** the most recent delivery failed, and hovering over the label reveals the error.
* **Disabled:** the destination gets no spans, and hovering reveals the reason.

The state can lag by up to a minute. If she sees **No data**, she can send a Messages API request from a workspace that the destination covers, wait about a minute and look again.